**What a runner tool's handler looks like in Go**

*Question:* Do I have to unmarshal raw JSON arguments inside my handler when Claude calls the tool? And what do I hand back?

*Answer:* No unmarshalling is needed. A handler for the Anthropic Go SDK's beta tool runner receives a `context.Context` and the tool's input as your own typed struct. It returns an `anthropic.BetaToolResultBlockParamContentUnion` and an `error`. For a text result, set the union's `OfText` field to a pointer to an `anthropic.BetaTextBlockParam`:

```go
func(ctx context.Context, input GetWeatherInput) (anthropic.BetaToolResultBlockParamContentUnion, error) {
    return anthropic.BetaToolResultBlockParamContentUnion{
        OfText: &anthropic.BetaTextBlockParam{
            Text: fmt.Sprintf("The weather in %s is sunny, 72°F", input.City),
        },
    }, nil
}
```

`GetWeatherInput` is a struct you define with a `City string` field, which is why `input.City` can be read directly. Pass this function as the third argument of `toolrunner.NewBetaToolFromJSONSchema`.